**Q: Our Owner enabled Claude Cowork for web and mobile on our Enterprise plan. Some staff have it, others don't. Why?**

Check which kind of role the affected people hold. On Enterprise plans, the "Cowork in the cloud" setting that an Owner turns on to make Claude Cowork available on the web and mobile covers users on a built-in role. It isn't enough for users on a custom role, who also need the Cowork in the cloud capability. If the staff without access are on custom roles, that capability is the second requirement to check, in addition to the setting your Owner has already enabled.